`dpa-review`, a skill in the privacy-legal plugin of Anthropic's claude-for-legal repository, addresses customer Data Processing Agreements (DPAs) that let the customer issue binding "instructions" to the processor. The skill identifies the risk as open-ended operational control over the user's company. Its remedy is a definition: Claude is told to define instructions as "documented in the Agreement or agreed in writing". This check belongs to the defensive review, which applies when the user's company is the processor.